A junior planner ran an estate review for a household while most of the firm's connected systems were down, and the reply offered fewer next steps than she usually sees. She asks whether a minimum was missed. The estate-and-tax-brief skill in Anthropic's Claude for Financial Advisors plugin normally has Claude close with two to four directions to go deeper, but it treats two as "a floor for a run that reached something, never a quota met by naming a direction that leads nowhere."

So a brief written around sources that never answered gets a shorter set of directions, with no padding. If the brief has nothing at all to go deeper into, the skill tells Claude to offer only the manual fallback it already owes, such as asking for a manual summary of the last meeting or a document to upload, and to stop there.